**Choosing a model for a coding agent that works for hours**

A team is building a tool that modernizes old accounting software. Their agent reads a large codebase, plans changes, edits files and keeps working through a long chain of steps. They want a Claude model designed for that kind of extended job, and finance wants a price to plan around.

Claude Opus 5.6 fits. Anthropic launched it on December 21, 2026, and built it for long-running agentic coding and knowledge work. Requests select it with the model ID `claude-opus-5-6`.

Pricing is per MTok, meaning per million tokens: $4 USD for input and $20 USD for output. If a modernization run consumes 10 MTok of input and produces 1 MTok of output, those rates give $40 for input plus $20 for output, or $60 USD in total.